A data analyst at a brewery-supply wholesaler wants two backlog numbers in a Python notebook, while her colleague wants the same numbers in a Rust service. Their order-forecasting agent runs on Claude Managed Agents (beta) with self-hosted workers, and the queue stats call provides both. In Python it takes the environment ID:

```python
import os

import anthropic

client = anthropic.Anthropic()

stats = client.beta.environments.work.stats(os.environ["ANTHROPIC_ENVIRONMENT_ID"])
print(f"depth={stats.depth} pending={stats.pending}")
```

`stats.depth` is the number of unclaimed items, and `stats.pending` is the number claimed but unacknowledged. TypeScript and Ruby also spell the call `client.beta.environments.work.stats()`. Her colleague's Rust version, like Java, is `client.beta().environments().work().stats()`. Go and C# use `client.Beta.Environments.Work.Stats()`, PHP uses `$client->beta->environments->work->stats()`, and the CLI command is `ant beta:environments:work stats`. Both should run outside the worker host with the organization API key.